A site reliability engineer wants a local copy of what last month's release of an internal add-on actually contained, so she can compare it with the current one. Her tools are in Go, and the add-on lives in her company's Anthropic organization.

`client.Organization.Plugins.Versions.Download` in the Anthropic Go SDK fetches the content of a plugin version through GET /v1/organizations/plugins/{plugin_id}/versions/{version}/content. Two details shape her code. The method returns a raw `*http.Response` instead of a typed SDK struct, so she reads the body herself. Its positional string argument is the version, not the plugin ID.

```go
// params is an anthropic.OrganizationPluginVersionDownloadParams
resp, err := client.Organization.Plugins.Versions.Download(ctx, version, params)
if err != nil {
	return err
}
defer resp.Body.Close()
_, err = io.Copy(file, resp.Body)
```

Here `file` is the local file she opened for writing.